# Worked Example: Undisclosed Location Data in a policy-monitor Sweep

This example follows a hypothetical case given by the policy-monitor skill of the privacy-legal plugin (anthropics/claude-for-legal), which in sweep mode compares saved outputs with a company's privacy policy.

**The facts.** The policy says "we collect name, email, and payment information." A privacy impact assessment (PIA) has approved collecting location data. Location appears nowhere in the policy.

**Classification.** The skill marks a gap REQUIRED when the policy makes a commitment that an output contradicts, or when processing is occurring and the policy has no coverage of it at all, on the reasoning that failing to update creates a material misrepresentation. This case is REQUIRED because the company is collecting data it hasn't disclosed.

**The report entry.** A REQUIRED gap uses this template:

```markdown
**Source:** [filename / output type that triggered this]
**What's happening:** [plain description of the new practice]
**Current policy:** [quote the relevant section — or "No coverage"]
**Gap:** [what's missing or inconsistent]

**Suggested language:**
> *Add to [section name]:*
> "[Drafted policy text — specific, consistent with house style of the actual policy]"
```

Here the source is the PIA, the practice is location collection, and the gap is the policy's failure to mention location. An ADVISABLE entry, used when the policy is silent but not in conflict, would have no Gap field: it lists the source, a description, the current policy quote (or "Silent"), and suggested language.

**Placement.** The `[section name]` slot must be filled. The skill tells Claude always to say which policy section the drafted text belongs in and, if the right section doesn't exist, to say so and suggest creating it.